**What `--add-dir` loads: skills, commands and subagents**

The `--add-dir` flag makes Claude Code read three extension folders from the added directory. Skills in `.claude/skills/` load with live reload. Command files in `.claude/commands/` load without live reload, and so do subagents in `.claude/agents/`. Command names can collide: when the added directory and the project each define a command with the same name, Claude Code runs the project's command.

```bash
claude --add-dir ../team-tools
```